# Questions admins ask about tags on Claude chats and sessions

Claude Enterprise lets work outside a project carry a tag, a spend category like `cost_code` with a value like `CC-1042`. Tags aren't available to organizations with a HIPAA configuration, CMEK, zero data retention, minimal data retention, FERPA, Access Transparency or data stored outside the US, or to those routing Claude Desktop through their own model provider.

**Can we make people choose a value?**
You can require as many as five tags on chats and sessions, provided each is set to "Predefined values only." Claude then prompts before the first message of a new chat, Cowork task or Claude Code session (version 2.1.345 or later in the terminal and VS Code), and when a routine is created. It stays silent in existing chats and in projects, and the prompt does not block work.

**Does a tagged chat capture all its cost?**
Not always. Some background work isn't tagged, and neither is part of each Research run's cost, though the chat's own messages count. A message still sends when its tag can't be checked in time, and that usage can't be tagged later.

**How do chat tags reach our reports?**
In the Analytics API cost report (beta), group by `tags.claude_apps[cost_code]` to include projects, chats and sessions. Grouping by `tags.claude_project[cost_code]` omits chats and sessions. Tag filter text travels in the URL and may appear in request logs. Organization and personal data exports may lack chat tags for now.

**What can a value contain?**
Up to 256 characters, including spaces and commas. Combined emoji, some Persian or Sinhala words, and other text relying on invisible characters is rejected. All users see tag names and values, so leave sensitive information out.

**Where is the off switch?**
Project tags do nothing until an Owner creates one. To turn them off, contact your account team.